Billing with thinking titles covers the full thinking tokens. Titles are the short status lines that the Claude Messages API streams in place of a thinking summary, available in beta when a request streams, sets `display` to `"titles"`, and sends `thinking-display-titles-2026-12-01`. A thinking block might show only a few titles, or none, and the charge is still for all of the thinking tokens.